For a monthly operations review, Rashid wants to count how many asks for extra Claude usage were settled by people and how many by his automation. Several settled rows name nobody at all.

The field he needs is `resolved_by` on the spend limit increase request in the Claude Enterprise Admin API, which is in public beta for Enterprise plans with usage credits enabled. It holds a `user_actor` when an admin acted in claude.ai. That includes auto-resolution, where the admin raised a seat-tier limit, enabled usage credit billing for the organization, or raised the member's limit. It holds a `scoped_api_key_actor` when the request was resolved through the Admin API. A `null` value has three possible causes: the request is still pending, the resolving admin's account has since been deleted, or Anthropic support resolved it. Rashid's count therefore needs a third bucket for resolved requests with a `null` resolver.